A controller who approves each batch of investor statements asks where she will find the audit agent's results, and which piece of the agent is allowed to create files at all.

The Statement Auditor managed-agent template in anthropics/financial-services gives that job to `flagger`, the tier it labels the Write-holder. `flagger` has the `Read`, `Write` and `Edit` tools and no connectors. It does not touch untrusted documents, meaning the generated LP statements, which only the `statement-reader` tier handles. The file that `flagger` produces is a sign-off spreadsheet:

```
./out/signoff-<batch>.xlsx
```

The `<batch>` part of the name is a placeholder for the batch. Of the template's three isolated tiers, `flagger` is the only one whose tool list includes `Write` and `Edit`.